Prompt caching for a multi-turn Claude API agent uses two mechanisms together. The first is a single explicit breakpoint, a cache marker that the developer places on the static system prefix. The second is top-level automatic caching, which covers the conversation tail, meaning the messages that build up after that prefix. The second mechanism carries a condition: it applies where automatic caching is available.